Pagination works the same way on the usage and cost endpoints of the legacy Usage and Cost API for Claude Console organizations. Make the initial request. If the response has `"has_more": true`, repeat it with `page` set to the returned `next_page` value, and continue until `has_more` is `false`.

```bash
# First request
curl "https://api.anthropic.com/v1/organizations/usage_report/messages?\
starting_at=2025-01-01T00:00:00Z&\
ending_at=2025-01-31T00:00:00Z&\
limit=7" \
  -H "anthropic-version: 2026-10-21" \
  -H "x-api-key: $ANTHROPIC_ADMIN_KEY"

# Response includes: "has_more": true, "next_page": "page_xyz..."

# Next request
curl "https://api.anthropic.com/v1/organizations/usage_report/messages?\
starting_at=2025-01-01T00:00:00Z&\
ending_at=2025-01-31T00:00:00Z&\
limit=7&\
page=page_xyz..." \
  -H "anthropic-version: 2026-10-21" \
  -H "x-api-key: $ANTHROPIC_ADMIN_KEY"
```